Which version wins when the numbers match? A developer at a local sports site faces that question with a match-recap writer built on Claude. Round two and round five of his tuning earned the same score on the eval, and he is about to flip a coin.

No coin is needed. His process is eval hill-climbing, the loop behind `/claude-api hillclimb` in which a Claude-powered app is changed, rerun against a fixed eval and compared with earlier rounds. The loop has a simple tie-break: when two rounds tie on score, prefer the later one. He picks round five.

The rule covers ties only. A later round that raised the train score (the cases read while iterating) without raising the held-out test score has overfit and is reverted, and so is a round that also regressed on train.